A developer at a data-journalism outlet is indexing Cowork transcripts so that editors can search past analyses. Long scripts and large command outputs stop midway, always at about the same length, and he starts hunting for a buffer bug in his parser.

The cut comes from the Compliance API itself. In Claude Enterprise session transcripts, both local (users' machines) and remote (the cloud), each `tool_use` input and each `text` entry in a `tool_result` is truncated to 10,000 bytes by default. A `tool_use` block is Claude's call to a tool, and a `tool_result` holds what came back.

The default can be raised on request, up to about 1 MiB for each input or entry. His indexer should ask for the larger size when full scripts matter, and still allow for anything beyond roughly 1 MiB being cut.